# Handover Checklist: What an Engineer Inherits from the custom-connector Skill

The `custom-connector` skill in Anthropic's Claude for Manufacturing plugin does not deploy anything. Its required wording is "A Claude skill produces artifacts; it does not stand up or host infrastructure." An engineer, a DBA or IT deploys the wrapper, view definition, Zap specification or export specification that it produces. Whoever takes over can check the following.

- [ ] **The tier decision is recorded.** It states which rung of the seven-tier access ladder was picked, why, and which options were ruled out on what evidence. The skill values this record above the code, because it keeps the same question from being argued again months later.

- [ ] **Difficult fields were reviewed rather than dropped or forced.** The skill names rate-based routing standards, cost elements such as material burden, lower-level assembly costs rolled into a parent, and units. A pieces-per-hour standard should show its stated transform to time per piece, with the original kept next to it.

- [ ] **Validation has a named scope.** The status line should read *validated for \<scope\>* and list open items. Admin-confirmed fields, sampled records with their count, checked transforms, and completeness against an independent source-system count appear as separate entries. A match with an export's own manifest does not prove that the source query was complete.

- [ ] **A Tier 7 export specification ends with three items.** Tier 7 is the scheduled export. The items are how it fails (silently, as the folder stops getting newer), how that is detected (the mandatory freshness check in `data-consolidate`), and who owns it. The owner is given as a role, such as "your ERP administrator," even when no name is known. A request that the user designate someone does not count.